Enterprise Frontier Safeguards has beta status, and its availability to a customer rests on that customer's agreement with Anthropic. Examples of such an agreement are the Internal use only terms, the Commercial Terms of Service (https://www.anthropic.com/legal/commercial-terms), and the Service Specific Terms (https://www.anthropic.com/legal/service-specific-terms). This warning accompanies the Safety Cases API, itself in beta, which an organization uses to list, read, and respond to Safety Cases over HTTP.